**Allowed in the request, but never async**

Being present in a request is one thing, and being run as an async call is another. Three kinds of call in the Claude Messages API can share a request with async tools yet can't themselves be async: those to server tools, those through the MCP connector, and those made by programmatic tool calling. A design that also relies on message threads or on server-side fallback should expect restrictions there as well, because both have only limited support with async tools.